For a design review at a concert-ticketing company, an architect must answer several questions about having Claude Platform send trace data to their monitoring system. How is the receiving end registered? Can the traces connect to the company's own? What governs delivery, and what happens when it goes wrong?

All of these concern OpenTelemetry API tracing, and one page addresses them: `https://platform.claude.com/docs/en/manage-claude/opentelemetry/api.md`. It covers:

- adding a destination, the place traces are delivered to, through the Admin API or the Console
- workspace selection
- `traceparent` propagation, the topic to read for carrying trace context along
- delivery rules
- limits
- delivery errors

The architect can take the registration answer from the first two items, the connection answer from the third, and the delivery answers from the last three.